A security operations lead wishes her analysts could investigate an incident by holding a conversation with their tooling. She asks which vendor offers that on top of Claude. Uptycs does, according to its entry in Powered by Claude, Anthropic's curated list of businesses that use Claude. Uptycs delivers a Claude-powered AI security assistant. The listing also explains how the platform works: it unifies CNAPP (cloud-native application protection platform) and XDR (extended detection and response) through a centralized security data lake. By bringing the two together in that central data lake, the platform enables natural conversation-driven investigations. In the directory, she will find Uptycs under two categories, Cybersecurity and Data and analytics.